A keyword filter sits in front of the coding assistant at a theater box-office vendor. Its author, Joaquín, added it because he feared that "thanks" or "what did you mean by that?" would launch a crowd of parallel agents.

His assistant follows Claude Platform's Python orchestration mode example, where `claude-opus-5-6` receives a mode reminder as a mid-conversation system message (supported on certain models and platforms). The mode makes fan-out to subagents the default for substantive requests, not for every request. Trivial or conversational messages are handled solo even while the mode is on, because the reminder instructs the model to treat them that way.

Joaquín can keep that instruction in his reminder text and leave the mode on through small talk. Substantive requests still multiply token usage, since one request can spawn many subagent conversations, so the mode suits work that justifies the cost.